**Q: Isn't the Account Intelligence Agent in Anthropic's agent-sdk-workshop basically a dashboard summarizer? If the metrics are green, the briefing just says things are fine, right?**

No, the exercise is built to challenge that assumption. Its central idea is that an account can look healthy on the dashboard and still be in trouble, and that good account intelligence surfaces the signals the dashboard doesn't show. The mock account A-2201 (Pelledryn Data Sciences) demonstrates it. Usage is up 40% quarter over quarter and there are zero support tickets, yet the interaction history shows that the customer's executive sponsor has announced they are leaving. An agent that only repeats the green metrics calls this an easy renewal and misses the risk. The starting system prompt tells the agent, "don't just summarize the data, interpret it."